The Browser Toolset Quickstart lives in the `browser-toolset` folder of the anthropics/claude-quickstarts GitHub repository. It is the minimal Chrome DevTools Protocol (CDP) example of Claude's browser toolset, `browser_toolset_20260801`, and it comes in both Python and TypeScript. Its example driver, the code that carries out the model's browser calls, is a few hundred lines long, controls one Chromium tab over raw CDP and implements five of the toolset's tools. Its README says the driver shows the interface and is not production code.